Freelance photographers drop files into a shared folder, and a studio assistant must upload them to Asana tasks with curl. The photographers chose the names, and some contain commas, semicolons or quotation marks.

Those characters are the hazard. The asana-api skill's reference, in Anthropic's claude-tag-plugins repository, warns that curl reads `,`, `;` and `"` in a name as more files and options. For `POST /attachments`, it therefore says never to write `file=@NAME` and never to put the original name in `filename=`. The file goes in on stdin, with a plain name that the assistant types herself.

For a file that someone else named, she gets the path into the variable `$f` using `find DIR -type f`, which skips symlinks, and redirects from it. The upload arguments then look like this:

```bash
-F "parent=TASK_GID" \
-F "file=@-;filename=report.pdf;type=application/pdf" < "$f"
```